# What to type: everyday Claude Code commands after 2.1.285

Claude Code 2.1.285, released on September 29, 2026, added or altered several commands used in daily work. Each need below is paired with what to type or click.

**"Show me this folder in the desktop app."**
`claude --desktop` was added for this. It opens the Claude desktop app on the directory you are in. Add `--continue` or `--resume <id>` to open it on a session.

**"Which of this plugin's options have I not filled in?"**
The new `claude plugin configure <plugin>` lists the options and shows the unset ones. Adding `--values-stdin` makes it save new values that it reads from stdin.

**"I'd rather change plugin options in VS Code."**
Open Manage plugins and click the gear on the plugin's row. The form behind it arrived in this release, and it also asks for unset options when you install a plugin that has any. The dialog now checks with you before removing a marketplace or switching off a plugin that the project's shared `.claude/settings.json` enables.

**"Enable Claude in Chrome by default."**
Use the /config panel. `/config chrome=true` was changed to send you there without enabling anything itself. If the feature is on, `/config chrome=false` still turns it off.

**"What is Claude Code running for itself?"**
Run `/tasks`, move to the "System tasks" row and press Enter. The release grouped Claude Code's own background work under that one row.